**Getting Claude to answer "OK, I will remind you"**

A user types, "Set a reminder for my doctor's appointment. It's a week from Thursday." For Claude to reply "OK, I will remind you" and have a real reminder behind that reply, it needs developer-built custom tools that cover gaps in its handling of time and reminders. Building those tools so Claude can schedule reminders for future dates is the practical tool use project of the Claude Academy course "Claude with Google Cloud's Vertex AI".